Inside a real-estate listing writer's pod on Azure Kubernetes Service (AKS), the identity environment variables needed to reach Claude are missing. The developer is about to hard-code them, although workload identity is already enabled on the cluster.

With Entra Workload Identity, the `azure-workload-identity` webhook supplies them once the manifests are right. The ServiceAccount needs an annotation holding the managed identity's client ID. The pod needs the `azure.workload.identity/use: "true"` label and must run as that account through `serviceAccountName`.

```yaml
apiVersion: v1
kind: ServiceAccount
metadata:
  name: claude-inference
  namespace: inference
  annotations:
    azure.workload.identity/client-id: <IDENTITY_CLIENT_ID>
---
apiVersion: v1
kind: Pod
metadata:
  name: inference-worker
  namespace: inference
  labels:
    azure.workload.identity/use: "true"
spec:
  serviceAccountName: claude-inference
  containers:
    - name: app
      image: your-registry/inference-worker:latest
```

The webhook then injects `AZURE_FEDERATED_TOKEN_FILE`, `AZURE_CLIENT_ID` and `AZURE_TENANT_ID`. The first variable points to the Kubernetes-projected service account token.